`--help` is the built-in discovery tool of `ant`, the command-line interface for the Claude API. Placed directly after `ant`, it prints the full list of resources that the CLI offers. Appended to a subcommand, it shows the flags and parameters that the subcommand accepts. Both answers appear locally in the terminal, so the usual order is to find the resource first and then ask about the action.

```bash
ant --help
ant files upload --help
```